A lab manager has two jobs for Claude this week. One follows a protocol that has to be identical on every run. The other is open-ended: she knows what a good result would look like but suspects her usual approach is not the best. A colleague told her never to give an AI instructions, only goals.

That rule is too broad. Claude Academy's AI Fluency for Scientists (beta) teaches that neither style is always better. Steps are the right choice when the method matters, and a protocol that must be the same every time is exactly that case, so she should spell out the first job. An outcome is the right choice when you can say what success looks like and are open to a better method, which describes her second job.